A skincare brand's Claude-powered product advisor reuses one long, cached ingredient reference on every question. The developer's cost script for the test suite has two terms, input and output, and treats cache activity as free.

Cache activity is part of an eval's bill. When the Claude API skill's eval-building workflow estimates dollars per full run, it prices every `usage` field recorded in the pilot, the trial run made beforehand:

- Base input tokens and output tokens use the model's listed rates.
- Cache writes cost 1.25× the input rate.
- Cache reads cost a rate that depends on the model, so he looks it up for the model under test.

His script therefore needs four terms. The underlying per-token prices come from first-party Claude pricing for first-party use, or from the provider's rate card on Bedrock, Vertex or another provider.